**Generated scripts that read well but won't run**

Priya builds an internal tool that asks Claude, through the Claude API, to write short Python functions for her data team. She checks the outputs by reading them, and they seem sensible. Twice this week, though, a colleague pasted one into a file and hit a parse error, and a third response arrived wrapped in a paragraph of explanation.

Code-based grading addresses this gap. It is an evaluation technique for prompts that generate code, taught in Claude Academy's Building with the Claude API course. Judging whether a response makes sense is not enough for code, so code-based grading also verifies two mechanical properties: the output has valid syntax, and it follows the correct format. Priya adds a code grader to her evaluation that tries to parse each response as the intended language, such as Python, JSON or a regex, and scores the result.